The 30-day indicator is one item in the fraud score of the fictional Acme Insurance manual used by the desk_agent eval in anthropics/claude-cookbooks. Step 9.9 restricts what can set it off to two kinds of date: the policy inception date and "limits increased" entries in the policy's change log. Each is counted from the date printed. A reinstatement of the policy does not count toward this indicator.